**State of a credential after an update fails with `credential_already_exists`**

`credential_already_exists`, status `409`, can refuse an update as well as an add in the Claude Tag API (beta; Claude Enterprise organizations only). It fires when another credential in the Bundle has the same `allowed_hosts` and `path_prefixes`. Following such a refusal, the credential you tried to update retains the hosts and paths it had before. The ID in `error.details.credential_id` belongs to the other, conflicting credential.